Claude API citations, which return the passages behind each claim, support three document types, and each has material that it handles best. Plain text is for prose and simple text documents. PDF is for PDF files that contain text. Custom content, a list of content blocks supplied by the developer, is for lists, transcripts, special formatting, and cases that need more granular citations.